Some gaps between Claude API requests are too long for a short prompt-cache lifetime yet short enough for a longer one, and those gaps are where extending the lifetime gains hits. To size the gain, sort the logged request timestamps, count hits (gap to the previous request <= the time to live, or TTL), and repeat the count for every TTL offered on the platform in use. The difference between results is the longer-TTL lever's ceiling for that application's actual traffic.